**We call Claude via bedrock-runtime rather than the other Amazon Bedrock option. Are the image rules looser on that path?**

No, the Messages API rules match. Amazon Bedrock (bedrock-runtime) supports vision through the Messages API for all Claude models, under three conditions:

- Image sources must be base64, so URL references and Files API `file_id` values are unavailable.
- A single image may be at most 5 MB, counted in its base64-encoded form.
- The total request size is lower.

Those are the same conditions that the Messages API has on Amazon Bedrock proper, so switching between the two gains you nothing for image input. The AWS offering without a base64-only restriction is Claude Platform on AWS.